# Comparison: One Pass by a Single Agent and a Claude Code Dynamic Workflow

Anthropic presents dynamic workflows in Claude Code as an answer to problems that are too big for one pass by a single agent, especially in complex, legacy codebases. It names three examples: hunting bugs across an entire service, migrating code when hundreds of files are touched, and stress-testing a plan from every angle before committing to it.

**Number of agents.** A single pass uses one agent. In a dynamic workflow, Claude dynamically writes orchestration scripts that run tens to hundreds of parallel subagents in one session.

**Division of work.** A workflow starts with Claude planning from the prompt, breaking the task into subtasks, and fanning them out. The pieces come back as a single, coordinated answer.

**Checking.** Within a workflow, results are checked before being folded in. Agents address the problem from independent angles, others try to refute their findings, and iteration continues until the answers converge. Anthropic says this is how a workflow reaches results a single pass can't.

**Time.** Anthropic's claim for dynamic workflows is: "Work you'd normally plan in quarters now finishes in days."

An audit shows the pattern in practice. According to Anthropic, early access users and teams inside the company used workflows for codebase-wide bug hunts, profiler-guided optimization audits, and security audits. The search of a service or repo runs in parallel, and every finding then gets independent verification so that the report surfaces real issues. Hardening passes over auth checks, input validation, and unsafe patterns follow the same shape.